Section 7.2 of the NIH/FDA clinical trial protocol template in Anthropic's clinical-trial-protocol skill has a specific instruction for studies of implantable devices. The protocol should discuss any pertinent information that will be provided to participants who withdraw or are discontinued. The examples it gives are whether and how the device can be removed, how to replace batteries, how to obtain replacement parts, and whom to contact.